Each morning, a script at a grocery delivery service re-downloads every message Anthropic has ever sent and compares the text with yesterday's copy, in case something was edited.

The comparison can go. These messages are Safety Notices, which cover an organization's Safety Cases or the organization itself, and they never change. In the Safety Cases API (in beta, part of the Compliance API) they have no `updated_at` field and no `order_by` parameter, so polling uses creation time:

```
GET /v1/compliance/review/notices
```

The script sends `created_at[gte]` and `order=asc`, and stores the largest `created_at` it has read to use as the next run's `created_at[gte]`. It reads every page by sending `next_page` as `page` until `next_page` is `null`. Results can repeat, so it matches Safety Notices by `id` before saving them. Safety Cases themselves work differently and should be filtered on `updated_at`.